The figures block is part of the structured dataset that `morning-plant-pulse`, in Anthropic's Claude for Manufacturing plugin, delivers behind its report so that the numbers can be checked. The skill says it matters most in this chain because nobody is watching the run. Every count on the page is printed from a computation and listed with its filter, and each trend point is listed with the records it came from. The defect to look for, according to the skill, is a problem count that does not equal the problems listed under it.